**Q: We hire abroad through BambooHR's employer of record service. I assume Claude can see those workers too once BambooHR is connected?**

That assumption is correct. The BambooHR listing in the Claude marketplace says that customers hiring through BambooHR's employer of record offering can also see three things through the connection: their global workers, the onboarding steps that are still outstanding, and which countries they can hire in. The listing states these abilities specifically for customers who hire through the employer of record offering, as an addition to the general features for employee records, time off, reports, hiring and goals. Requests run under the access of the BambooHR user who connected.